**I assumed refusal handling with Resumable Messages was only on Anthropic's own API. We call Claude through Bedrock's Converse API. Are we out of luck?**

It isn't limited to Anthropic's API, but Converse won't work. Refusal handling with Resumable Messages (beta header `resumption-2026-10-08`) is available in beta on these platforms:

- Claude API
- Amazon Bedrock
- Amazon Bedrock (bedrock-runtime)
- Claude Platform on AWS
- Claude Models on Google Cloud, both Anthropic managed and Google managed
- Microsoft Foundry

On bedrock-runtime, the feature works through InvokeModel only, so you would need to move those calls off Converse. Check your AWS region too: neither of the two Amazon Bedrock options offers the feature in AWS GovCloud.